**Q: Got a 400 saying "a maximum of 4 blocks with cache_control may be provided" right after restarting my Claude message thread from its params. The old thread ran fine. Why now?**

A thread created from `thread.params` sends each message exactly as you originally supplied it, including every `cache_control` prompt caching breakpoint. If you marked a block on many turns, those marks now arrive in one request and exceed the limit of 4, which produces a `thread_unsupported_request` error. The SDK helper for message threads (beta, header `message-threads-2026-08-12`) drops breakpoints from earlier turns in a replay or in a fork's first turn, but not on the params route. Remove the extra breakpoints from `messages` before you create the new helper.